`client.messages.create`, the standard message call in the Claude API TypeScript SDK (`@anthropic-ai/sdk`), also handles vision, meaning image input. The user message's `content` becomes an array rather than a string. That array holds a `{ type: "image", source: {...} }` block for the picture and a `{ type: "text", text: "..." }` block for the question. The image's `source` is either a URL or base64-encoded data.

```typescript
const response = await client.messages.create({
  model: "claude-opus-5-6",
  max_tokens: 16000,
  messages: [
    {
      role: "user",
      content: [
        { type: "image", source: { type: "url", url: "https://example.com/image.png" } },
        { type: "text", text: "Describe this image" },
      ],
    },
  ],
});
```